"Keep the held-out set held out" is a rule with two consequences for a results page built beyond `report.html` in an eval hillclimb, where a Claude app is changed and rescored round after round. The held-out set is the test split of the eval cases. First, the rule limits what the page may display. Second, it restricts the use of whatever is displayed: nothing the page shows about a test case feeds the next proposed change.